**The prospect-intake skill: purpose and boundaries**

Claude for Financial Advisors is a plugin from Anthropic that gives advisors ready-to-run workflows for Claude Cowork, each written as a skill made of plain instructions. The `/prospect-intake` skill covers the first stage of work with a potential client. It takes the account files a prospect hands over, such as statements, exports and screenshots, and cleans and normalizes them into one consolidated view.

Three deliverables come out of that view. The first is a plain-English summary that the prospect can read. The second is a detailed handoff for the firm's analysts. The third is a friendly "what to expect" memo, which is offered as an email draft once it is approved.

The skill stops at intake. It does not write the proposal, recommend an allocation or quote fees. The full investment proposal, with its proposed allocation, expected outcomes, fees and transition plan, is built by the firm's analysts from the handoff.

An advisor can start the skill with direct requests such as "prospect intake", "new prospect intake", "clean up [prospect]'s statements", "process [prospect]'s files" or "what to expect note for [prospect]". Looser remarks made before any file exists also trigger it, including "I have a new prospect", "I met with a potential client/customer", "[name] is interested in becoming a client" and "how should I proceed with [name]".

Those looser triggers fit the skill's inputs. The prospect's name is required and the files are needed as well, but a request with nothing attached is a normal place to begin. Step 1, "Find the Files", directs Claude to ask a single question up front: should it look for the files in the advisor's connected tools, or would the advisor rather upload them in the chat?